**I've been burned before by models returning almost-valid JSON. If I use structured outputs in the Claude Agent SDK, I assume I still need my own loop that catches bad output and asks again?**

Not for schema mismatches. Structured outputs is the Claude Agent SDK feature in which the model returns JSON that is validated against a schema you define. When the model's output doesn't match that schema, the SDK itself tells the model to retry. Validation and the retry both happen before the result reaches your code, so you never see malformed JSON. What you receive has already passed the schema check, and you can parse it directly.